`POST /v1/organizations/invites`, the Admin API endpoint for inviting people to a Claude Enterprise organization, refuses duplicates. It responds with status 400 in two situations: the email address already has a pending invite, or the address belongs to someone who is already a member. In either case the error names the existing resource that caused the conflict.